A team lead reviewing the eval setup for a code-review bot notices that the runner refuses to run when its files change. She concludes that this check contains the agent doing the tuning, and she suggests loosening the command permissions for their `/claude-api hillclimb` sessions, where an app is improved through repeated eval runs.

That conclusion overrates the check. The eval scaffold's harness-integrity gate hashes harness files and makes the runner exit with code 2 when the hash differs from the approved one. It is a change detector layered on top of the loop's security boundary, and it is not a second boundary. It cannot stop an agent that can already write anywhere the user can. The scope of the allowlist does that job, so the session's standing approval should stay limited to the one eval runner command.